**Three endpoints, one set of data-handling terms**

Calls to `/v1/agents`, `/v1/sessions` and `/v1/environments` are the ones that the data-handling terms for agent-identity access to MCP servers apply to. Among those terms is a lack of HIPAA eligibility, which every sub-feature of Claude Managed Agents shares. The sub-feature in question is workload authorization grants, available in beta, which let an agent call an OAuth-protected MCP server as itself.